A copywriter has a 50-word pitch for a meal-kit ad and would like the avatar to deliver it in a single clip. The UGC video pipeline in the QuickDesign skill, found in the anthropics/claude-plugins-community repository, warns against this. It says not to fit more than 30 words into one Seedance segment, because the pacing collapses to "chipmunk speed". The limit lines up with the default model, `seedance-2.0-r2v`, whose durations are whole numbers from 4 to 15 seconds. The pipeline matches that grid to natural speech at roughly 30 words per 15 seconds, or 2 words per second. The copywriter's pitch therefore belongs in more than one segment, each with at most 30 words. Going multi-segment brings its own requirement: Segment 1's extracted audio must be passed as `--reference-audio` to the later segments so the voice stays the same.